A parser that demands every documented field, or that raises on an unknown category, is too strict for Inference hooks tool calls (Claude Enterprise only). The AI security server has to accept tool descriptions where inapplicable or unknown fields are simply omitted, and it has to answer new categories with a verdict even though nothing else may accompany them. The one dependable field of `tool_info` is `type`, so this Python code treats the rest as optional:

```python
info = block["tool_info"]        # block: a tool_use block in a tool call frame
kind = info["type"]              # on every tool; new values might appear
origin = info.get("origin")      # omitted, never null, when unknown
```